When a government organization wants Anthropic's tools delivered through the cloud it already uses, its region determines whether FedRAMP High authorization applies. Anthropic states this condition for two products that can be obtained that way, Claude Code and Claude Desktop. The option appears among the ways to access Claude that Anthropic sets out on its Claude for government page.